**Q: I tend to type to Claude the way I talk. Yesterday I sent something like "I need to know about those things people put on their roofs that use sun - those solar panel things, I think they're called." Is that fine, or should I phrase it differently?**

Rephrase it. Anthropic's "Building with the Claude API" course uses that very request as its example of a vague prompt and offers this replacement:

```
Write three paragraphs about how solar panels work.
```

The rewrite is clear in the course's sense: it uses simple language, says exactly what is wanted, and opens with Claude's task. It names the subject (how solar panels work) and the amount of text (three paragraphs). Your original version circles around the topic and never says what Claude should produce.